**Calling Claude with a `gcloud` access token and a workspace in the URL**

An access token from `gcloud auth application-default print-access-token` can authenticate a curl call to the Claude Messages API. The call carries three headers:

```bash
-H "Authorization: Bearer $(gcloud auth application-default print-access-token)"
-H 'Content-Type: application/json'
-H 'anthropic-version: 2026-10-21'
```

Project and workspace ID are written into the URL path as segments after `projects/` and `workspaces/`, with `locations/global` between them:

```
https://claude.googleapis.com/v1/projects/$ANTHROPIC_GOOGLE_CLOUD_PROJECT/locations/global/workspaces/$ANTHROPIC_GOOGLE_CLOUD_WORKSPACE_ID/invoke/v1/messages
```

This address is the Messages endpoint for Google Cloud (Anthropic managed).